Growers using a farm advisory app receive seasonal soil reports, and the most useful material sits in rainfall graphs and a drainage diagram. The developer assumed those graphics were out of reach and asked agronomists to retype the plotted values.

Retyping can stop. With PDF support in the Claude API, the model is given an image of each page, so a prompt may target charts, diagrams and other content that isn't text. The developer sends the report in a `document` content block to `claude-opus-5-6` and follows it with a question:

```python
{"type": "text", "text": "Which month peaks in the rainfall graph, and does the written summary agree?"}
```

The answer can use the visual material and the written material together. PDF reading relies on Claude's vision capabilities, so it carries the same limitations as other vision tasks.